**Finding out why a runner's poll failed**

When a poll fails on a runner in a Claude Code self-hosted environment, a public beta for Team and Enterprise plans, the reason is available from the runner's health port. That text can include host names as well as wording from a proxy or the server, and it is readable by everyone able to reach the port. The runner, which executes cloud sessions on your hosts, puts the reason in the `last_error` field of its `/healthz` response from Claude Code v2.1.347 onward.